**The `tunnel-setup` Secret on Helm**

`tunnel-setup` is the Kubernetes Secret that holds a Claude Enterprise MCP tunnel's setup token on Helm, under the key `setup-token`. If the old Secret holds the wrong credential, record which one before replacing it. Paste the token at the prompt:

```bash
kubectl -n mcp-tunnel delete secret tunnel-setup --ignore-not-found
(
  printf 'Setup token: '; read -rs TOKEN; echo
  [ -n "$TOKEN" ] && printf %s "$TOKEN" |
    kubectl -n mcp-tunnel create secret generic tunnel-setup \
      --from-file=setup-token=/dev/stdin
)
```

Success prints `secret/tunnel-setup created`. An install with another install name uses it in place of `mcp-tunnel`, and a research preview tunnel needs release 3.0.0 or later.